A newsroom's tools developer produces one file per month listing documents uploaded to Claude. Her script trims dates after the download, and she worries that an upload at exactly midnight could land in two files.

The Compliance API Activity Feed applies the window itself through four dotted sub-parameters: `created_at.gte`, `created_at.gt`, `created_at.lte`, and `created_at.lt`. They combine with other filters such as `activity_types[]`. An inclusive start with `.gte` and an exclusive end with `.lt` lets consecutive months share a boundary without overlapping:

```bash
curl --fail-with-body -sS -G \
  "https://api.anthropic.com/v1/compliance/activities" \
  --data-urlencode "activity_types[]=claude_file_uploaded" \
  --data-urlencode "created_at.gte=2026-04-01T00:00:00Z" \
  --data-urlencode "created_at.lt=2026-05-01T00:00:00Z" \
  -H "x-api-key: $ANTHROPIC_COMPLIANCE_ACCESS_KEY" \
  -H "anthropic-version: 2026-10-21"
```

Dropping the `created_at.lt` line selects all file uploads from April 1, 2026 onward.